**Q: I thought assigning Claude roles from directory groups was a SCIM-only thing. And I can't find the toggle anyway.**

It isn't limited to SCIM. The **Enable group mappings** option works with both Just-in-time (JIT) provisioning and SCIM directory sync, and it controls role or seat tier assignment in Claude or Claude Console based on group membership in your Identity Provider (IdP). A Team plan, which has JIT but not SCIM, can therefore still map groups.

The toggle appears in the **User provisioning** section once you select either JIT or SCIM as the provisioning mode, so check whether Invite only, the default, is still selected. After selecting a mode, hold off on "Save changes" until all users are assigned to your Anthropic application in the IdP, since unassigned users get deprovisioned.